**I switched to a custom content document for finer citations, put my whole style guide in one text block, and now Claude's citations point at everything. What went wrong?**

One block equals one chunk. In a custom content document, the Claude API performs no further splitting, and a chunk is the smallest unit that Claude can cite. A style guide supplied as a single text block can only be cited whole.

Granularity is set by how you divide the material. One block per rule allows rule-level citations, and one block per chapter allows nothing narrower than a chapter. This Python snippet builds the document's `source` from a list of rule strings:

```python
source = {
    "type": "content",
    "content": [{"type": "text", "text": rule} for rule in rules],
}
```

If sentence-level citations are enough, a plain text document gets that chunking automatically.